**Decision guide: which part of the Instagram plugin for Claude fits the job**

The Instagram plugin in the Claude marketplace is for answering Instagram direct messages (DMs) and comments from Claude. Its listing covers several situations, and the right starting point depends on what you want to do.

*You want to link your account, or you are unsure whether it is linked.* This is the work of the component named configure. It explains how to connect an Instagram account to Claude through the plugin's connector, which is the link between Claude and Instagram, and it checks whether the account is connected. It is meant for requests to set up, connect or configure the connection.

*You want to end the link.* Disconnecting is covered by configure as well.

*You want to work through what is waiting for a response.* The component named inbox reads, triages and answers DMs and comments. Provided the Instagram connector is signed in, it lists the conversations and comments still awaiting an answer and drafts replies to them. Only the replies you approve are sent.

*You have one exchange and want help with it.* The listing gives pasting as the alternative to signing in. Paste the conversation into Claude and you receive a draft reply written in your voice, a quick read of the lead (the prospective customer in the exchange) and a suggestion for the next step.